**One settings file turns web publishing off**

Diego, a financial analyst who scripts reports, can have Claude Code publish results as a web page in most of his folders. In one shared repository the option never appears, whatever he puts in his own settings.

The repository's `.claude/settings.json` contains this:

```json
{
  "disableArtifact": true
}
```

`disableArtifact` is a deprecated Boolean, replaced by `enableArtifact`, that can sit in any Claude Code settings file. A value of `true` turns off the Artifact tool, which publishes session output as a private web page on claude.ai, for every session the file applies to. No other file turns it back on, which explains why Diego's personal edits fail.

The fix is to remove the key from the file that sets it, since `false` is ignored. When `disableArtifact` is unset, the tool follows his account's availability.